A developer at a game studio writes one table component with Back and Forward buttons for everything her team runs on Claude Managed Agents. Back works for sessions. On the agents list, her code fails while reading a field that isn't in the response.

Claude Managed Agents (beta) currently supports backward pagination only on `GET /v1/sessions`. That endpoint's response includes `prev_page`, an opaque cursor for the previous page, which is `null` on the first page. Endpoints without backward pagination leave `prev_page` out of the response entirely. The field is absent there, not `null`.

Her component needs to handle three states. A missing `prev_page` means the endpoint can't page backward through the API. A `null` value means the user is on the first page of sessions. Any other value is a cursor that the Back button sends as the `page` query parameter.